**Crossbeam Skills: an overview**

Crossbeam Skills is a plugin listed in the Claude marketplace at claude.com/marketplace/plugins/crossbeam-skills. Its listing describes it as a set of "ready-made Claude Skills for partnership and go-to-market teams." Go-to-market, often shortened to GTM, refers to the work of bringing a company's offering to buyers.

The plugin's stated purpose is to carry three kinds of information from Crossbeam into revenue workflows: partner overlap, co-sell context and ecosystem signals. The ecosystem here is a company's set of partners, and co-selling means working an account with a partner's help. Five workflows are named as destinations for this information: co-sell plays, ecosystem-qualified prospecting, account briefs, pipeline prioritization and partner outreach.

Six skills are included:

- `crossbeam-api-guide`
- `crossbeam-co-sell-copilot`
- `crossbeam-ecosystem-prospecting`
- `ecosystem-informed-account-brief`
- `ecosystem-informed-outreach-writer`
- `ecosystem-powered-pipeline-prioritization`

Five of these names echo the five workflows. The remaining one, `crossbeam-api-guide`, deals with access to the data itself. According to the marketplace listing, it takes any question of the form "how do I get Crossbeam data into X" and routes it to the right access method. There are four such methods: the REST API, Webhooks/Signals, the MCP server and the in-app AI Chat. Along with choosing among them, the skill points to the exact docs and scopes involved.